`/ai-governance-legal:cold-start-interview` is the command that invokes the setup interview of the `ai-governance-legal` plugin in Anthropic's `claude-for-legal` repository. Its description names two file conditions for use: the practice profile (the plugin's config `CLAUDE.md`) is missing, or the profile still contains `[PLACEHOLDER]` markers. It also lists three user phrases that should trigger it: "set up ai governance plugin", "onboard me" and "configure ai governance".

```
/ai-governance-legal:cold-start-interview
```